Two unrelated families named Chen are clients of the same practice, and their advisor, Priya, worries that a summary of private holdings could be built on the wrong one. The alts-brief skill in Anthropic's Claude for Financial Advisors plugin tells Claude never to proceed on a name match alone. The skill reads no CRM, so the matching happens in the reads, which are the per-platform queries that Claude dispatches to subagents. Claude sends them with the name and the level (household, trust, account) exactly as Priya gave them. A read that finds several candidates, or a different household, returns `IDENTITY MISMATCH` together with what it saw. That is the point at which Claude shows Priya the candidates and asks which one she means, before building anything on the name.